**"We're on AWS": which Claude retirement schedule is ours?**

*Everything we run is on AWS, so Amazon decides when our Claude model goes away. Correct?*

It depends on which product you call, since two different ones are involved.

Claude Platform on AWS is operated by Anthropic. The dates on Anthropic's model deprecations page cover it, and that page names the platform wherever its date for a model is different.

Amazon Bedrock is partner-operated and sets its own retirement schedule, so a Claude model's lifecycle status and dates can differ from what Anthropic lists for its own platforms. For Bedrock, check the model tables: there is one for `bedrock-mantle` and one for `bedrock-runtime`.